**Our API key belongs to a team workspace, not Default. Is the `default` part of the Claude Managed Agents trace URL a fixed string, or do I have to change it?**

You have to change it. A session's trace URL is assembled from two values, the workspace and the session ID. The version with `default` fits API keys that are in the Default workspace:

```typescript
console.log(`Trace: https://platform.claude.com/workspaces/default/agents/sessions/${session.id}`);
```

For a key in any other workspace, that workspace's ID takes the place of `default`. In TypeScript, with your ID held in a `workspaceId` variable:

```typescript
console.log(`Trace: https://platform.claude.com/workspaces/${workspaceId}/agents/sessions/${session.id}`);
```

In both lines, `session` is the object that `client.beta.sessions.create` returned, and `session.id` fills the last path segment.